The International Rescue Committee's (IRC) health dashboard pilot in Burkina Faso, which used Claude to turn inconsistent frontline health data into offline dashboards, drew interest from other IRC teams. Kristy Crabtree, the IRC's Global Lead of Technology for Programs, told Anthropic that both the nutrition team and the economic recovery team wanted to do the same thing. Their interest came just from word of mouth. In her words, the work was "trying to scale on its own."